The infringement-triage skill in the ip-legal plugin of Anthropic's claude-for-legal repository prescribes its tone as "Factor-by-factor, flag-by-flag. No hedging prose." The guardrail at the top of the output, which says that the document is a triage and not a finding, handles scope. The skill's stated aim is that a lawyer leaves knowing exactly which factors are flagged, which defenses apply, and what to do next to either assert or stand down.